`PresentationExtension` is the means by which a vertical adds UI to a commerce agent built on Anthropic's anthropics/commerce-agents packages. The commerce-architecture skill of the commerce-builder Claude Code plugin names it alongside a prohibition: do not add a domain tool to a core package. Apart from the UI added through `PresentationExtension`, the vertical keeps the rest in its own code.